After hearing news about a fund, a senior advisor wants to know who in her book owns it. She habitually speaks of her "families", but that word is the one to avoid here. The file `ask-caisey.md` in Anthropic's Claude for Financial Advisors plugin fixes the wording that Claude sends to CAISey, CAIS's assistant: "Which of my clients hold a position in {fund}?" The placeholder `{fund}` is the fund's name as given, with its share class where one was given. The file says to ask about "my clients" and never about "families", because CAISey has taken "families" as a question about the fund alone. The question names no household, so it opens its own thread and does not ask CAISey to name one.